Mei-Ling, refereeing a short note for a student journal, keeps flipping back to a tiny boxed result that is invoked only once. She wants to recommend a change and justify it. In the presentation guide of the math-olympiad skill, from Anthropic's claude-plugins-official repository, such a thing is an "orphan lemma": one that is stated, proved, cited once and three lines long. The instruction to the presentation agent, which rewrites proofs already verified as correct, is to inline it, placing the argument where it is used. The same guide notes when a lemma stays standalone: if it is used twice, or if its statement alone clarifies the structure. Mei-Ling can check those two conditions and, if neither holds, ask for the merge.